**Running Claude apps gateway as an internal Cloud Run service**

One to eight instances, a timeout of `3600`, internal-only ingress, the `claude-gateway` service account, and the config mounted at `/etc/claude/gateway.yaml` with three secrets injected as environment variables: those are the Cloud Run choices in the Google Cloud example for Claude apps gateway. Treat them as a working illustration, since the example isn't a supported production setup. With `PROJECT_ID`, `REGION` and `VPC` set in the shell, a single `gcloud run deploy` applies them:

```bash
gcloud run deploy claude-gateway \
  --image="${REGION}-docker.pkg.dev/${PROJECT_ID}/claude-gateway/gateway:<version>" \
  --region="$REGION" \
  --service-account="claude-gateway@${PROJECT_ID}.iam.gserviceaccount.com" \
  --min-instances=1 \
  --max-instances=8 \
  --timeout=3600 \
  --ingress=internal \
  --network="$VPC" --subnet=cc-gateway-subnet --vpc-egress=private-ranges-only \
  --set-secrets=/etc/claude/gateway.yaml=gateway-config:latest,GATEWAY_JWT_SECRET=gateway-jwt-secret:latest,OIDC_CLIENT_SECRET=gateway-oidc-client-secret:latest,GATEWAY_POSTGRES_URL=gateway-postgres-url:latest \
  --no-invoker-iam-check
```